**Q: What permissions does my key need for the Claude Tag API?**

The Claude Tag API (beta, Claude Enterprise organizations only) accepts an Enterprise Admin API key that carries at least one of two scopes:

| Scope | What it opens |
| --- | --- |
| `read:claude_tag` | All `GET` endpoints |
| `write:claude_tag` | All `POST` and `DELETE` endpoints |

A key can hold either scope or both. Nothing else works: no other scope on the key grants access to these endpoints. A script that only lists resources needs `read:claude_tag`, a script that only makes changes needs `write:claude_tag`, and one that lists first and then changes something needs the pair.